The cash-flow-snapshot skill belongs to Anthropic's Small Business plugin, named small-business in the GitHub repository anthropics/knowledge-work-plugins. It includes a worked example built around a small services business that has QuickBooks and PayPal connected, with three active customers, monthly payroll and office rent. The customers (Acme Corp, BlueSky LLC and Crestwood Inc), their invoices and all the dollar amounts are illustrative sample data.